Catalog work at a pet supply shop falls to Owen, who has noticed that several dog beds get seen in Google's shopping results but are rarely clicked. He wants the numbers per item, and he may need to change the product entries afterward.

The `google-merchant-center` skill in the Windsor.ai for Shopping Feeds plugin for Claude fits both needs. Its description says it analyzes and updates Google Merchant Center products through Windsor.ai. It is used when someone asks about their Merchant Center product feed or their Shopping results, such as clicks, impressions and CTR (click-through rate) by product.

Owen can ask for impressions, clicks and CTR by product to find the weak dog beds. Because the skill updates products as well as analyzing them, it also covers changes to those Merchant Center entries.